Two needs land on a university IT analyst's desk in the same week. One is a nightly job that talks to Zoom with nobody at a keyboard. The other is a tool in which each lecturer acts on their own behalf after granting permission. She wonders whether both call for the same kind of Zoom app.

They match two different Zoom OAuth app types, as described in the Token + Scope Playbook of the partner-built Zoom plugin in Anthropic's knowledge-work-plugins repository. Server-to-Server OAuth is for backend automation and has no user consent screen, which fits the nightly job. User OAuth (authorization_code / PKCE) is for per-user actions and involves user consent, which fits the lecturers' tool.

Identifying which type an app uses is the playbook's first step in diagnosing a Zoom REST API token failure.